**Q: There's a text box on the Claude's memory page where I can describe changes. What does it do, and is it handled entirely on my machine?**

That box is part of the **Claude's memory** page in Claude Desktop 20.10192.0 or later on third-party (3P). You reach the page from **Settings > Your Claude** by clicking **Open**, where your configuration turns on the Claude tab. You tell Claude in the box what to change, and Claude then adds, edits, or deletes memory notes.

The change isn't purely local. To carry it out, Claude Desktop sends the list of notes, along with the notes that Claude reads, to your organization's inference provider. The same page also lets you read, edit, and delete each note yourself.